**Where does the latency improvement in programmatic tool calling come from? My tools take the same time either way.**

The saving is on the model side. In ordinary tool use, the workflow makes a round trip through the model for each tool call. With programmatic tool calling on the Claude API, Claude writes a script that runs in the code execution container, and the model is not re-sampled between the tool calls inside that one execution. Checking 50 endpoints therefore doesn't require running the model between one check and the next. There is a small fixed overhead for container startup and script generation, which can exceed the savings for a few calls with small responses. The code execution tool must be `code_execution_20260120` or later.